**Is an approval callback mandatory for a Claude desktop driver, or can I leave it out?**

That depends on whether your driver has keyboard tools. In the beta computer toolset (Python and TypeScript SDKs), implementing any of `type`, `key`, or `hold_key` makes a `confirm` callable required. `confirm` is the function that approves or refuses each call. Omit it and the constructor raises a configuration error. The exception is when `configs` turns those keyboard tools off.

Here `MyDesktop` is your driver class, `display` controls the desktop, and `askUser` is your own prompt function:

```typescript
const desktop = new MyDesktop(display, {
  confirm: (ctx) => askUser(`Allow the "${ctx.member}" tool?`)
});
```

Where no `confirm` is passed, the SDK runs every call, clicks included.